**Briefing: the ad-copy bottleneck on Anthropic's Growth Marketing team**

**Document.** "How Anthropic's Growth Marketing team cut ad creation time from 30 minutes to 30 seconds with Claude Code" is an Anthropic article published on January 26, 2026. Its subject is Austin Lau, a growth marketer at the company who built Figma plugins and automated ad generation workflows without writing any code.

**The demand.** Performance marketing at scale needs a constant stream of fresh creative. The article says that Google's responsive search ads alone call for 15 unique headlines, and that every few weeks the copy has to be refreshed without losing brand voice or the value propositions it conveys. Austin added that "the copy requirements for Google are less flexible due to the strict character counts."

**The manual process.** For search ads, Austin used to open Google Sheets, brainstorm headlines and descriptions, check the character counts himself, and paste the results into Google Ads. Visual ads took more steps. He copied a Figma frame several times, fetched headline copy from a Google Doc, and pasted it into Figma, repeating this for ten or more variations and for multiple aspect ratios.

**The change for search ads.** Austin built a Claude Code workflow that helps brainstorm and create upload-ready copy for responsive search ads. It draws on existing campaign and ad performance data to help inform which types of messaging resonate with prospects.

**Reported result.** Anthropic's article states that this workflow saved hours per week on copy creation and character validation. With less time going to mechanical tasks, Austin could run more copy experiments and iterate faster on what performs best.